**Q: I run a small security operations group and I'm curious what pain points pushed Anthropic's security people to build their own platform. What was wearing them down?**

Before building CLUE (Claude Looks Up Evidence), its detection and response platform, Anthropic's Detection Platform Engineering team asked what drained its energy, felt repetitive and blocked impactful work. Three answers stood out. Alert triage could eat up hours before analysts knew whether a threat was real. Manual correlation across disconnected systems slowed everything down. Constant context-switching between query languages and interfaces created cognitive overhead that compounded through the day.

Anthropic describes the familiar pattern as an analyst jumping between five or six tools, each with its own query language. For most teams, it says, simple investigations consume hours and complex ones can stretch across days.